**Q: I grouped plugin usage by RBAC group and the groups add up to more than the organization total. Groups should partition the total, so is the API double-counting by mistake?**

The overlap is by design. With `group_by[]=rbac_group_id` on the Claude API's `GET /v1/organizations/analytics/plugins`, a user is attributed to every group they held at any point during each covered UTC day. Someone who belongs to two groups, or who moved from one group to another during a day, is attributed to both.

Grouped rows are therefore not an exclusive partition, and they can sum above organization-level totals. For the organization-wide figure, make a request without that grouping instead of adding up group rows.